An engineering lead, Farah, is training a junior developer on a recipe-planning server. The junior proposes skipping the answers to lookups that turn out to be unneeded and wants a reason why every one must be answered.

The server uses Model Context Protocol (MCP) sampling, meaning it gets model generations through the client. Sampling requires each tool use from the model to be matched, in the very next user message, by a tool result whose `toolUseId` equals the tool use's `id`. Farah gives the three purposes. Tool uses are always resolved before the conversation continues. Provider APIs can process several tool uses concurrently and fetch their results in parallel. The conversation keeps a consistent request-response pattern.

She adds that sampling is deprecated as of protocol version 2026-07-28, so their existing server SHOULD migrate to direct LLM provider API integration and new implementations SHOULD NOT adopt it.